**Hooks for rules in a Claude Code plugin**

A hook runs something automatically at a point in Claude Code's lifecycle, such as after every file edit, and a plugin keeps its hooks in `hooks/hooks.json` at the plugin root. It is the component to use for a rule that must hold every time, for example blocking edits to protected files. A skill, by comparison, is a `SKILL.md` that Claude can load when its description matches the task or that the user runs as a command.